A strict tool on the Claude API does not always stream its input in small, immediate pieces. The input can arrive in larger parts, or all at once at the end of the call. This remains possible when fine-grained tool streaming is on, that is, when the tool sets `eager_input_streaming` to `true` so that the API sends input without its usual buffering and validation step.